**Remote MCP servers and `.mcpb` files for 3P users**

Remote MCP servers can't be added from the app's settings by users of Claude Desktop on third-party (3P), and users can't install desktop extension files (`.mcpb`) either. Two other routes remain open. A plugin that a user installs can still include remote servers. A Code session can also load servers that the user defines in Claude Code's own configuration, which means `~/.claude.json`, a project's `.mcp.json`, or the `claude mcp add` command.